**Code-only validation and retries (Claude Managed Agents, beta)**

Code-only validation tests an agent's answer in the application without calling any model. For a Q&A-style agent that handles one question at a time, it is acceptable even though model-based second passes are discouraged. Confirming that every cited quote appears word for word in the underlying document is a typical case. An answer that fails may go back to the same session for another attempt, a few times at most.